**The scArches loading and mapping steps**

The scArches workflow in the label transfer reference of the scvi-tools skill (bio-research plugin, Anthropic's knowledge-work-plugins repository) begins by loading a saved scANVI reference model. It then calls `freeze_layers()`, which the code comments label "Surgery: prepare for query integration". The query data, meaning the unannotated cells that need labels, is prepared against the reference model and loaded into a new query model.

```python
scanvi_ref = scvi.model.SCANVI.load("reference_model/")
scanvi_ref.freeze_layers()
scvi.model.SCANVI.prepare_query_anndata(adata_query, scanvi_ref)
scanvi_query = scvi.model.SCANVI.load_query_data(adata_query, scanvi_ref)
```